**Q: Does hooking up Shopify, NetSuite or Xero switch cash-flow-snapshot to a different forecasting method?**

It doesn't. The cash-flow-snapshot skill in Anthropic's small-business plugin treats them as additional legs into the same model, mapped in `reference/v2_sources.md`, and the forecast logic stays unchanged. Shopify supplies payment inflow timing, often a commerce business's largest single inflow, which settles on a delay worth modeling. NetSuite is a ledger of record that provides accounts receivable (AR), accounts payable (AP), fixed costs and the cash balance via reports and SuiteQL. Xero is also a ledger of record, providing aged receivables, bills, bank balances, and the organisation's currency and financial year.